**400 error after adding "Here are the results:" to my tool reply. Why?**

The order of blocks is the cause. In a Claude API `user` message that carries tool results, all `tool_result` blocks go at the start of the content array, and any text goes after the last of them. This version triggers the 400:

```json
{
  "role": "user",
  "content": [
    { "type": "text", "text": "Here are the results:" },
    { "type": "tool_result", "tool_use_id": "toolu_01" }
  ]
}
```

This one is valid when the assistant turn called only client tools, the ones your code runs:

```json
{
  "role": "user",
  "content": [
    { "type": "tool_result", "tool_use_id": "toolu_01" },
    { "type": "text", "text": "What should I do next?" }
  ]
}
```

If a server tool call in that turn still lacks a result block, leave the text out entirely.